`prefer1m` is a subfield of `inferenceModels` that Claude Desktop v1.21459.0 (2026-07-14) added for third-party (3P) deployments. It makes a model's 1M-context variant the default selection in the model picker. The subfield has this effect when it is paired with `supports1m`, so the two are set together.